**Finding gaps in a case methodology**

A single solution to a consulting case shows only one way through it. To spot gaps in their method and add techniques to their analytical toolkit, a learner can set their own work beside another valid solution. Claude can provide that comparison later in the same case practice conversation: the learner requests a different but equally strong approach, or an alternative analytical path, and learns a new way to solve the case they just worked.